Deleting a session along with its worktree shouldn't cost you the code written there, so Claude Code tells Claude to save a background session's changes before the job ends, provided they were made in a worktree Claude entered. Expect a commit made without a prompt, a push of the branch if a remote exists, and a draft pull request where the task warrants it. In the research-preview agent view, that pull request shows as a `#N` label on the row. To keep committing or pushing in your own hands, say so in the task, in memory, or in `CLAUDE.md`.